**Keeping a growing chat history cached**

A conversation sent to the Claude API gets longer with each exchange, so the point marked for caching has to advance with it. The Claude Cookbook prompt caching tutorial published August 14, 2024 handled this in Python by tagging a single turn in `messages` per request: the newest user message received `"cache_control": {"type": "ephemeral"}` on its text block, while earlier user turns and all assistant turns went out as stored. Because the tagged message changes each time, the cache breakpoint travels forward, a technique called incremental caching.